**The Spotify Plugin in the Claude Marketplace**

The Claude marketplace on claude.com carries a listing for a Spotify plugin, which brings the Spotify service into conversations with Claude. Its stated purpose is discovery. The listing presents the plugin as a way to find music, podcasts and audiobooks through recommendations personalized to the individual listener, and it sums this up in the tagline "Music and podcast recommendations, just for you."

Music requests are made by asking. A person using the plugin can ask for songs, artists, albums or playlists and then play them in Spotify. The listing illustrates this with three occasions: a run, a study session and a party. Someone who asks for music for one of these gets matching songs, artists or playlists placed directly in the conversation.

Spoken audio is covered as well. According to the listing, users can find podcasts and audiobooks that match their interests, so audiobooks belong to the plugin's scope even though the tagline mentions only music and podcasts.

The listing also names the plugin's tools. There are six:

```
create_playlist
get_currently_playing
search
add_to_library
fetch_tracks
Remove_from_library
```

Five of these names are written entirely in lowercase. The sixth, `Remove_from_library`, appears in the listing with a capital R. Two of the six names refer to a library, `add_to_library` and `Remove_from_library`, while only `search` consists of a single word.